A scheduled deployment in Claude Managed Agents (beta), which runs an agent on a cron schedule, moves off an archived subagent or a retiring or retired model in three ordered steps:

1. Update the agent: remove or replace the archived subagent, or make the model changes.
2. Update the deployment with the same agent ID in `agent`, so it takes the agent's latest version.
3. Unpause the deployment if it is paused.

Steps 2 and 3 in Python:

```python
client.beta.deployments.update(deployment.id, agent="agent_01ghi789")
client.beta.deployments.unpause(deployment.id)
```